Some agent failures appear only after a busy first turn with several tool calls, or after a contradiction earlier in the session, so a test that begins from a clean state passes on every config and yields no meaningful data. For that reason, part of an eval suite should open on conversation histories that are long, messy, or contradictory. Ali Shazal and Matthew Koen give this advice in Anthropic's September 2, 2026 article "A guide to the anatomy of effective commerce agents," noting that most suites they had seen leaned on clean-state cases.